# Worked example: an early-access plugin pilot in Claude Code on the Enterprise plan

A company on the Enterprise plan wants one team to try new versions of its internal Claude Code plugins before everyone else. It delivers policy with server-managed settings, which are entered as JSON in the claude.ai admin console.

The platform team first hosts two marketplaces, or plugin catalogs, that point at different refs of the same plugins. `stable-tools` is for most staff and `latest-tools` is for the pilot team.

The stable group receives an `extraKnownMarketplaces` entry for `stable-tools` with `"autoUpdate": true`. The pilot group receives the same setting for the second marketplace:

```json
{
  "extraKnownMarketplaces": {
    "latest-tools": {
      "source": { "source": "github", "repo": "your-org/latest-tools" },
      "autoUpdate": true
    }
  }
}
```

Enterprise administrators can give each group its own configuration in the admin console, so the pilot group gets one. A group's configuration is not merged with the organization-wide configuration. Suppose the organization-wide one registers the official marketplace and sets `disableSideloadFlags`. The snippet above would leave the pilot group with neither, so the administrator copies in every setting and every marketplace that the group needs.

To see whether the pilot team uses the plugins, the administrator calls the Analytics API, which offers this endpoint on the Enterprise plan:

```
GET /v1/organizations/analytics/plugins
```

The response gives daily install and invocation counts per plugin, covering both Claude Code and Cowork. The counts can be grouped by RBAC group to compare teams, or by user. Any plugin activity that arrives at Anthropic without a plugin name is reported together in one `third-party` row.